**Turning off scheduled tasks and reminders for an organization**

An administrator who wants Claude to stop setting reminders in Claude Desktop on third-party (3P) uses the same control that switches off scheduled tasks, the saved prompts that run on a schedule in the Claude tab and the Code tab. Turning it off blocks new reminders and also stops delivery of those that were already set and are still waiting. The way to do it is to set the `scheduledTasksEnabled` key to `false`.